**Which Managed Agents resources end up archived, not deleted, when I destroy them in Terraform?**

Two types in the Anthropic Terraform provider: `anthropic_beta_agent` and `anthropic_beta_deployment`, both of which call beta APIs. In each case `terraform destroy` archives the resource permanently. For a scheduled deployment, archiving also ends its schedule.

Mind the link between the two. An agent takes its deployments with it, so destroying the agent archives them permanently as well. If one deployment should keep running, move it to a new agent before you destroy the old agent.

Some resources in the provider have deletion protection, which is on by default. While it's on, `terraform destroy` stops with an error instead.